Devon pushed three fixes to his Claude Code plugin this week, but teammates report that they still have the old behavior. His manifest, `.claude-plugin/plugin.json`, hasn't changed in a month:

```json
{
  "name": "deploy-tools",
  "version": "1.2.0"
}
```

The `version` field is the likely cause. Setting it pins the plugin to that version until the author changes it, so Devon has to edit the string to move users on. The value is a plain version string, and Claude Code doesn't check it against semver (semantic versioning).

Three kinds of plugin aren't pinned by this field: a plugin with a `command` source, a plugin from a marketplace hosted on claude.ai, and a plugin loaded in place from a marketplace added from a local path. If Devon tests with one of those, `version` won't hold his copy back.